**What attaches at `sessions.create`**

`sessions.create` is the point where both vaults and the model attach to a Claude Managed Agents session. A credential inside a vault that a running session already holds can still be updated, but a different vault or a different model means a new session. For this reason the model picker in Anthropic's road trip planner quickstart starts a new trip:

```ts
client.beta.sessions.create({
  agent: { type: "agent_with_overrides", id: agentId, model: "claude-opus-5" },
  // ...
});
```